The wildcard subject `repo:your-org/*`, when it is the only constraint in a GitHub Actions federation rule for Workload Identity Federation (WIF), matches every repository the organization has. With no `ref` constraint it also accepts `pull_request` runs triggered from forks. As a result, any person able to open a pull request against one of those repositories could obtain a federated Anthropic token for the Claude API. Scope the rule's `match` block as narrowly as the use case permits rather than leaving it like this:

```json
"match": {
  "subject_prefix": "repo:your-org/*"
}
```